A DevOps contractor named Tomasz is reading an old deployment runbook. One step says only "add a new certificate to the tunnel through Anthropic's API," and he has to write down which request that step means so the client can audit it.

The matching operation in the Claude API is Create Tunnel Certificate, one of the beta organization endpoints for MCP tunnels. It uses the POST method on this path:

```
POST /v1/organizations/tunnels/{tunnel_id}/certificates
```

The only placeholder in the path is `{tunnel_id}`, which identifies the tunnel. Tomasz has to record the method as well as the path, because a GET on the same path is a different operation, List Tunnel Certificates. His note should also say that the Claude API reference marks Create Tunnel Certificate as **Deprecated**.